The Zoom plugin for Claude, a partner-built entry in Anthropic's knowledge-work-plugins repository, makes three points about Zoom API rate limits in its known-limitations reference. First, the endpoints that create and update meetings are classed as "Heavy", a category with stricter limits. Second, response headers show how much quota remains. Third, developers should implement exponential backoff, meaning progressively longer waits between retries, when they receive 429 errors.